A newsroom tool answers questions using house style rules that rarely change and a packet of articles replaced each day. Its developer started marking every paragraph for reuse and now wonders how many markers make sense.

Prompt caching on the Claude Messages API allows up to 4 breakpoints, each set with `cache_control`. More than one is needed in just three cases:

- A growing conversation moves the breakpoint 20 or more blocks past the last cache write, leaving the earlier entry outside the lookback window.
- Sections update at different frequencies and should be cached independently.
- Cost optimization calls for explicit control over what gets cached.

The newsroom tool is the second case. It needs two breakpoints: one `"cache_control": {"type": "ephemeral"}` on the style rules and another on the daily articles, so each is cached separately.